**Git requirement for a git-hosted plugin marketplace (Claude Desktop on 3P)**

Git must be installed on each device that uses a git-hosted plugin marketplace, which is a `marketplace.json` catalog of plugins kept in a repository. The package depends on the platform:

- Windows: Git for Windows
- macOS: the Xcode Command Line Tools
- Linux: the `git` package

Claude Desktop 20.12914.0 or later removes this requirement, except when a marketplace entry sets `credentialKind` to `"userGit"`. Marketplaces that users add themselves in **Code** continue to need Git as well.